A 302 redirect is your answer to the user's sign-in click after a pushed authorization request succeeds in the Sign in with Claude beta. The browser carries your client ID and the `request_uri` that `/v1/oauth/par` returned, and nothing more. Your back end keeps `state`, `nonce` and the code verifier for Steps 2 to 4, in which it checks the callback, exchanges the code and validates the ID token. The redirect's target is the authorize endpoint:

```
https://auth.claude.com/oauth/authorize?client_id=...&request_uri=...
```